Marisa maintains the cloud accounts at a freight company, and she wants the shipment-tracking agent to run as an IAM role from her own AWS account. The role identifier a colleague pasted into the ticket has only eleven digits in the account part.

Claude Managed Agents (beta) handles this with `execution_identity`, the principal that an agent's runs execute as. In `POST /v1/agents`, sent with `anthropic-beta: managed-agents-2026-04-01`, she sets `type` to `aws_role` and supplies `role_arn`. The ARN can be at most 2048 characters and must match this pattern:

```
^arn:aws(-[a-z]+)*:iam::[0-9]{12}:role/[\w+=,.@/-]+$
```

The pattern demands exactly 12 digits for the account ID, so the pasted value doesn't qualify. With the full account number, the body looks like this:

```json
{
  "model": "claude-opus-5-5",
  "name": "Shipment tracker",
  "execution_identity": {
    "type": "aws_role",
    "role_arn": "arn:aws:iam::123456789012:role/my-agent-runner"
  }
}
```